**Reviewer's briefing: checking MCP tool use in a Claude Code plugin command**

This briefing draws on the tool-usage reference in the mcp-integration skill of the plugin-dev toolkit, part of anthropics/claude-plugins-official. MCP stands for Model Context Protocol, through which a configured server provides tools to a plugin.

**Wildcards.** A command's frontmatter, the header at the top of its file, may contain `allowed-tools: ["mcp__plugin_asana_asana__*"]`, which pre-allows every tool from that one server. The reference marks wildcards "Use Sparingly", so check whether the command truly needs all of the server's tools.

**Instruction steps.** In the reference's example commands, the full tool name appears in `allowed-tools` and again in the numbered steps of the body. Its task-creation instructions gather details from the user (title, which is required, plus description, project, assignee and due date), call `mcp__plugin_asana_asana__asana_create_task`, and show a confirmation with the task link.

**Parameters.** Every MCP tool has a schema that defines its parameters, and `/mcp` in Claude Code displays it. The reference's sample schema is JSON with `name`, `description` and `inputSchema`. Inside `inputSchema`, `properties` gives each parameter a `type` and a `description`, and a `required` array lists the mandatory ones, such as `"required": ["name", "workspace"]` for `asana_create_task`. Compare the details a command gathers with that array.

**Call pattern.** The reference names four patterns for commands and agents: simple tool call, sequential tools, batch operations and error handling. Identify which of them the command follows.

**Loops over items.** A command that calls one tool repeatedly fits batch operations. It should get the list of items, call the tool for each item while tracking success or failure, and finish by reporting a summary of results.